**How are tool definition classes named in the Anthropic Java SDK?**

*Autocomplete shows me tool classes that start with `Tool` and others that start with `BetaTool`. What separates them, and which set should I import?*

The prefix tells you the endpoint family. Non-beta tool definitions follow the pattern `Tool*` and belong to `com.anthropic.models.messages`; `ToolBash20250124` and `ToolTextEditor20250728` are two examples. The beta counterparts follow the pattern `BetaTool*` and belong to `com.anthropic.models.beta.messages`.

```java
import com.anthropic.models.messages.ToolBash20250124;
import com.anthropic.models.messages.ToolTextEditor20250728;
```

Choose by the call you make to the Claude API. Requests sent through `client.messages()` draw on the non-beta package, so they take the `Tool*` classes. Requests sent through `client.beta().messages()` draw on the beta package, where the `BetaTool*` classes are defined.